**The `matches regex` filter operator**

`matches regex` is an operator for pull request filters on the GitHub trigger of a Claude Code cloud scheduled task (formerly a routine, in research preview). It tests the whole field value rather than searching for a substring. The pattern `hotfix` matches only a title that is exactly `hotfix`, with nothing before or after it. To match any title that has the word somewhere in it, write:

```
.*hotfix.*
```

When a literal substring match without regex syntax is all you need, the `contains` operator does that.